**What should I watch in S3 to know that an EFS attach is really live?**

Watch the prefixes `slab/` and `safeguards-data/slab/`. With Enterprise Frontier Safeguards (EFS, in beta) customer-owned storage, new objects arriving under either one confirm that attaching the bucket to a workspace has taken effect.

The first object isn't a green light, though. Anthropic's servers don't all pick up the change at once, so send only test requests with no sensitive data until 10 minutes after that first new object arrives.

This signal fails when the bucket is shared. If another workspace already sends data to it, new objects don't show that your latest attach has taken effect. In that case, ask your Anthropic account team before you send real traffic.